"Are we finished?" asks the manager of a team building a real-estate listing writer. An engineer registered the product in the Claude Console yesterday so that brokerages can pay for their own AI usage, but nobody has a checklist for what complete looks like.

For Linked billing, the beta Claude API feature through which customers pay from their own Claude organization, a finished OAuth app has four things:

- A client ID, the app's public identifier.
- Client authentication, which proves that requests to `auth.claude.com` come from the app.
- An operator service account, the non-human account that can bill linked customers.
- A default workspace, where requests that use a customer's own access token run.

One decision completes the list: the team must have chosen whether the app gets refresh tokens.